What should a team do if its current model is too old to appear under **Migrating from** in the Claude Opus 5.6 migration guide? The answer depends on the model family. With a Sonnet model earlier than Claude Sonnet 5, the first step is the separate Claude Sonnet guide. With an Opus model earlier than Claude Opus 4.1, the team selects Claude Opus 4.1 and works through its changes and migration checklist.